**We trim history to keep long agent sessions manageable: cutting old turns, summarizing, shortening old tool output. That's housekeeping rather than editing, isn't it? We're on Claude Mythos 5.1.**

To the Claude API's preserved-thinking check, it is editing. On Claude Mythos 5.1 and other preserved-thinking models, each `thinking` block's `signature` records every message before it, and the history you resend has to match. Truncation, client-side compaction (your own code condensing the history), and old tool results trimmed later all rewrite earlier turns. So does media dropped by a size cap, which is easy to overlook. In each case the reasoning after the edit point is lost (`drop_block`) or the request fails (`error`).